**Q: We regenerated and saved our signing secret months ago. If Terraform replaces our Anthropic organization webhook endpoint, the saved secret carries over to it, right?**

It does not. With the Anthropic Terraform provider, a replacement creates a new endpoint, and that new endpoint has a new signing secret. Terraform does not store the secret, because it is not an attribute of `anthropic_beta_organization_webhook`. After any replacement, regenerate the secret again through the API, using the resource's `id`, and store the value it returns:

```
POST /v1/organizations/webhooks/{webhook_endpoint_id}/regenerate_signing_secret
```

Deliveries can start as soon as an endpoint is created, so your receiver cannot verify requests to the new endpoint until this step is done.